With HIPAA readiness or a similar data setting on your Claude Console organization, you can't submit connectors in the Console, and the way forward is to contact Anthropic support. This matters to teams setting up sign-up from your connector, a part of the Signing in with Claude beta in which Claude offers **Continue with Claude** to anyone eligible who adds the connector. Zero data retention and a customer-managed encryption key have the same effect as HIPAA readiness and lead to the same place: support rather than the Console.